# Recipe cards: uploading, extending and faking Claude calls in Rust

Three short recipes for the Anthropic Rust SDK follow. The SDK is in beta, which means a minor release before 1.0 can include breaking changes.

## Card 1: give Claude a file

Create an `Upload` from one of two origins, send it, and wrap the resulting file ID in a document block for use in a message.

```rust
// A PDF on disk:
let upload = Upload::from_path("report.pdf")
    .await?
    .content_type("application/pdf");
// Or content already in memory:
let upload = Upload::from_bytes("Crabs walk sideways.", "notes.txt").content_type("text/plain");

let file = client.files().upload(upload).await?;
let document = DocumentBlockParam::from_file_id(&file.id);
```

## Card 2: send and read fields the SDK has no types for

You need the `serde_json` crate, so run `cargo add serde_json` first. The names `new_parameter` and `new_field` stand in for the real ones.

```rust
let params = params.extra_field("new_parameter", true);
let message = client.messages().create(params).await?;
let fields = serde_json::to_value(&message)?;
println!("{}", fields["new_field"]);
```

Should the response lack `new_field`, the lookup gives null.

## Card 3: run a test without the real Claude API

Enable the mock with `cargo add anthropic --features test-util` and import `anthropic::transport::mock::MockHttpClient`. Queue the reply before the call, and inspect the recorded request after it. Here `params` was built with `.max_tokens(1024)`.

```rust
let api = MockHttpClient::new();
api.push_message(Message::mock("Hi!"));

let message = api.client().messages().create(params).await?;

assert_eq!(message.text(), "Hi!");
assert_eq!(api.last_request().json()["max_tokens"], 1024);
```

The first assertion checks the queued response that the mock served, and the second checks the JSON body that your code sent.